To run detection, prioritization, and remediation as one continuous loop, an Accenture platform brings four kinds of information together: assets, identities, threats, and controls. These form a single operational model for Claude Opus to reason across. Anthropic covered this agentic platform in May 2026 when it reported on partners using Opus for cybersecurity. Accenture's name for it is Cyber.AI.